support@anthropic.com is the email address Anthropic gives for additional questions about Claude API pricing. A developer writes to it when something about costs is still unclear, for example after reading how credits are bought or how discounts combine. Enterprise pricing discussions have a separate address, sales@anthropic.com, which covers options such as volume discounts and custom terms.